Marcus has been burned by noisy scanners that flagged the same non-problem three times on one line. When his manager proposes letting Claude read the team's GitHub pull requests, he asks what stops it from doing the same.

The proposal is Code Review, available on Team and Enterprise plans. Each review runs on Anthropic infrastructure and moves through four stages. In Find, several agents examine the diff and the surrounding code in parallel. Verify then checks those candidate findings against the code and filters out false positives. During Rank, whatever remains is deduplicated and ordered by severity. Post puts the results on the pull request.

The Verify and Rank stages address Marcus's two complaints, false alarms and repeats. The review still uses AI and may miss bugs or security vulnerabilities, so an empty result doesn't prove the code is sound.